Credentials for a self-hosted Claude Managed Agents server have two permitted sources: environment variables, and the identity that your cloud provider attaches to the host. The YAML settings file is never one of them. That rule covers `compose.config.yaml` on Docker Compose and the server Helm chart's `server.config` value on Kubernetes alike, because each of those is the server's settings file for its deployment type.